A recorded strip is a deterministic, documented removal of `thinking` blocks from the turns that a Claude API harness retains after a client-side sliding window or keep-tail compaction. Without the `compact-2026-09-04` beta, that thinking cannot pass preserved thinking's prefix check, which requires unchanged history before each block. The strip is equivalent in effect to sending `drop_block`, a mode of `prefix_mismatch_behavior`, from the compaction onward. Never strip in the middle of a tool round. Whichever option is chosen, measure its impact and record the decision.